A founder who still answers customer emails himself has a practical question: from inside Claude, can he open a new ticket, find an old one, read its messages, and change it? His company handles support in Pylon, a customer support platform whose Claude Marketplace listing speaks of "support issues."

Five of the ten tools in the Pylon integration for Claude deal with issues, and their names line up with his list. For a new issue there is create_issue. For finding existing ones there is search_issues, and get_issue retrieves an issue. The messages on an issue come through get_issue_messages, and update_issue covers changes. Together these five match the purpose that the listing states for the integration, which is to search, manage, and resolve customer issues directly from Claude.